**Isn't debug-zoom-integration marked as user-invocable, like something I call myself in the Zoom plugin?**

No. The skill's frontmatter, the block of settings at the top of its SKILL.md file, sets `user-invocable` to `false`. These are the two relevant lines, with the description field between them omitted:

```yaml
name: debug-zoom-integration
user-invocable: false
```

The skill is part of the partner-built Zoom plugin in the GitHub repository anthropics/knowledge-work-plugins. The name is easy to confuse with `/debug-zoom`, a separate skill at `skills/debug-zoom/SKILL.md` that the plugin's README lists among its explicit slash workflows for triaging a broken Zoom integration. The `user-invocable: false` line described here is in the debug-zoom-integration file.